**I tack a reminder on after each round of tool output, and Claude Sonnet 5.5 seems to skip it. These are my own instructions, so why?**

The frequency is the likely cause. Claude Sonnet 5.5 can treat your own instructions and reminders as a prompt injection, and ignore them, if they come after every tool result. Being the operator doesn't exempt you from that.

This also covers turn-scoped reminders on the Claude API, which are system messages with `clear_at: "next_user_message"`, sent with the beta header `mid-conversation-system-clear-at-2026-08-21`. On Claude Sonnet 5.5, don't send one after every tool result. Send a system message only when something has changed. Leave the reminders already sent in `messages`, because removing or rewording one makes the thinking after it invalid.